**Combining `worktree.baseRef` and `worktree.symlinkDirectories` in Claude Code**

Two sub-keys of the `worktree` object can be set together in Claude Code's settings.json. With `baseRef` set to `"head"`, new git worktrees branch from your current `HEAD` in place of the default, `origin/<default-branch>`. With `symlinkDirectories` listing `node_modules`, each new worktree gets a symlink to the main repository's `node_modules` directory, so that folder isn't duplicated on disk.

```json
{
  "worktree": {
    "baseRef": "head",
    "symlinkDirectories": ["node_modules"]
  }
}
```